**Q: While building my own stuff in the Agent SDK workshop repo, I keep digging back through the demo to remember how a pattern went. Is there a quick reference somewhere?**

The `anthropics/agent-sdk-workshop` repository includes a reference card at `docs/CHEATSHEET.md`, which lists every SDK pattern on one page. It is meant to stay open while you work. From inside the `extend/` directory, the relative path is `../docs/CHEATSHEET.md`. The card pairs well with the recipes in `extend/`, such as adding a tool, adding a sub-agent or creating a breakout, because those recipes introduce no new concepts and reuse patterns from the guided demo and breakouts.